**The customer's own past EFS use can rule out their project**

An end customer whose Anthropic organization kept Enterprise Frontier Safeguards (EFS, beta) buckets in a Google Cloud project 20 days ago can't reuse that project for a bucket a platform sets on their user profile. Such a bucket counts as the platform's, and 20 days falls inside the 33-day window. The outcome is the same if the earlier buckets were another platform's: a separate project is needed. The underlying rule limits each project to EFS buckets for a single organization.